While adding the ability to run code to his data-analysis app, Jamal finds teammates' snippets that look almost alike but end in different dates. He can't tell which part of the entry is fixed and which part varies.

These snippets all declare the code execution tool of the Claude Messages API. In the `tools` array, its `name` is always `"code_execution"`. The `type` selects the version and is one of four values: `code_execution_20250522`, `code_execution_20250825`, `code_execution_20260120` or `code_execution_20260521`.

```json
[
  {
    "type": "code_execution_20260521",
    "name": "code_execution"
  }
]
```

Moving to another version means that Jamal edits the `type` string and leaves the name alone. The versions are not identical. For example, `code_execution_20260120` adds REPL state persistence to `code_execution_20250825`, and the code execution tool guide explains what each version adds.